**What `max_tokens` value should an agent on the Claude API use?**

Start by checking whether the Effort documentation recommends a `max_tokens` value for your target model. If it does, use that number. Otherwise set 64,000 for agentic work, which is also the published starting point when the effort parameter is at `xhigh` or `max`.

Go higher, up to the model's maximum output, when a single cut-off attempt would be costly. Stream responses of this size. A generous value makes sense because the model never sees `max_tokens`, and reaching it simply truncates the response mid-thought with `stop_reason: "max_tokens"`.